**What does "limited availability" next to Claude Mythos 5.2 in the batch prices actually require of us?**

It means your organization has to be verified by Anthropic before it can use the model. Limited-access models are available only to organizations verified through Anthropic's verification programs, and the Cyber Verification Program is one example of such a program. In the Message Batches API price list, the label appears on Claude Mythos 5.2, Claude Mythos 5.1 and Claude Mythos 5.

To request access, apply to the verification program that covers your use case. Having a listed batch price, such as $4 per million input tokens and $20 per million output tokens for Mythos 5.2, doesn't remove that requirement.